A science museum's education team wants slide decks for visiting school groups. Their developer has been keeping a rigid template into which generated text gets pasted, on the assumption that a model could supply the words but not the layout.

Claude's latest models, such as Claude Opus 5.6 on the Claude API, create presentations, animations, and visual documents themselves. They follow instructions strongly in this work and usually produce usable output on the first try, so the template may not be needed. Results are best when the prompt asks for design quality by name, covering design elements, visual hierarchy, and animation:

```text
Create a professional presentation on [topic]. Include thoughtful design elements,
visual hierarchy, and engaging animations where appropriate.
```

The developer replaces `[topic]` with the subject of the visit, such as how volcanoes form. The phrase "where appropriate" leaves Claude to place animations only where they fit.